A plain-text math instruction overrides the LaTeX default of Claude's latest models, which use LaTeX for mathematical expressions, equations and technical explanations unless told otherwise. The instruction rules out LaTeX, MathJax and similar markup, and names ordinary characters to use in their place:

```text
Format your response in plain text only. Do not use LaTeX, MathJax, or any markup
notation such as \( \), $, or \frac{}{}. Write all math expressions using standard text
characters (e.g., "/" for division, "*" for multiplication, and "^" for exponents).
```